**Seeing a project's state at a glance when Claude runs many threads**

If you want to know where a project stands by looking at Slack, its Claude threads and working context need to be gathered together. Giving the project a channel of its own does this, and it eases review when Claude Tag is running many tasks that each wait on your judgment. The habit is called one channel per project.